An inventory of secrets at a moving-company quote bot turns up five admin keys: some old, some recent, and one from a test organization. The developer needs one that can fetch the cases Anthropic sends for review.

On Claude Platform, those Safety Cases come through the beta Safety Cases API, part of the Compliance API, which must be turned on. The credential is a Console Admin API key. An organization admin creates it, and there are no scopes to select.

The creation date decides access. Every such key created while the API is available to the organization gets it. A key created before then never gains it, and a test organization's keys don't get it either. So the developer should ask an admin for a new key if none of the five qualifies. Since access comes automatically, the company should limit who can create and hold these keys, and delete the unneeded ones.